A ticketing platform runs its support agent across two machines. One executes agent jobs and must use an API address other than the default. The other receives event notifications over HTTP and has to check that they are genuine. The developer is unsure which setting goes where.

Self-hosted Claude Managed Agents (beta) has one environment variable for each need, and you set both yourself.

`ANTHROPIC_BASE_URL` overrides the default API endpoint. It is optional and belongs on the worker host, the machine whose worker serves the environment's queue. Without it, the default endpoint applies.

`ANTHROPIC_WEBHOOK_SIGNING_KEY` verifies incoming webhook payloads. It belongs on the webhook handler host, the machine that receives those notifications.

For the ticketing platform, the first variable goes on the job machine and the second on the notification receiver.